Marta, a product manager who also handles her startup's Zoom app settings, is puzzled. Her engineer says the server is online and publicly reachable, yet not a single notification has arrived.

The fourth check in the Zoom plugin's webhooks runbook, found in Anthropic's knowledge-work-plugins repository, concerns event subscription setup, and it happens in the app config instead of the code. Two things need confirming. Feature/Event subscriptions must be enabled in the Zoom app config, and the required event types must be selected and saved.

Marta opens the app config to verify that subscriptions are switched on, that each event type her product depends on is selected, and that the selection was saved. The runbook's decision tree supports looking here: when no events are received, it names an unreachable endpoint or a wrong subscription as the causes.